The single-agent-loop skill, part of Anthropic's single agent loop kit and run in Claude Code, begins with an audit. It then stops to show a verdict for each subagent: fold, merge, call as a tool, or keep. The user corrects anything it got wrong. From there the skill works the plan one change at a time. Every change gets its own eval run and a comparison, and the user decides whether it stays.